**Nulls appear and disappear in different columns**

After a move from Claude's legacy Usage and Cost API, empty values land in new places. Usage lacking a geo or tier, once labeled `inference_geo: "not_available"` and `service_tier: "standard"`, is now `null` in both fields. The default workspace, once `null`, shows its real `workspace_id`, except that Claude Enterprise integrations on an Analytics API key receive `null` for `workspace_id` and `api_key_id`. To select the geo-less rows in the Usage and Cost Analytics API (beta), the filter remains `inference_geos[]=not_available`.